Managing inference location limits from code rather than the Claude Console is a job for the Admin API. When creating a workspace or updating one, a request can state which geos are permitted (`allowed_inference_geos`) and which one is the fallback (`default_inference_geo`). An Update Workspace request may include just one of them, and the omitted field retains its current value. In both Create Workspace and Update Workspace requests, the fields sit inside the `data_residency` object.